**`api.wif.workspaceId` and `ANTHROPIC_WORKSPACE_ID`**

`api.wif.workspaceId` (Helm) and `ANTHROPIC_WORKSPACE_ID` (Docker Compose) pass the workspace ID at deploy time for an MCP tunnel on Claude Platform (research preview). Set the one for your deploy method when the tunnel uses programmatic access through Workload Identity Federation and lives in a workspace other than the organization's default. The federation rule's service account must also be added to that workspace, since the Tunnels API authorizes against the service account's workspace memberships.